Tracking caption state in a Zoom Windows Meeting SDK application involves three kinds of change. A change in live transcription status is reported by `onLiveTranscriptionStatus(SDKLiveTranscriptionStatus status)`. A change in whether captions are enabled is reported by `onCaptionStatusChanged(bool bEnabled)`. A change of spoken language is reported by `onSpokenLanguageChanged(ILiveTranscriptionLanguage* spokenLanguage)`. In the captions guide of the Zoom plugin, kept in Anthropic's knowledge-work-plugins repository, these are virtual callbacks that the example listener overrides from `IClosedCaptionControllerEvent`.